# Study note: "works on every model" covers custom tools, not forced calls

Two availability questions about Claude Platform are easy to merge, and they have different answers.

**Where can a custom tool run?** A custom tool is one that you define yourself, and every Claude model supports it. The wiring follows the API. In the Messages API, definitions go in the request's `tools`, and the exchange uses `tool_use` and `tool_result` blocks. In Managed Agents, the tool is declared on the agent with `type` `"custom"`, and the exchange uses events.

Both APIs offer custom tools, on all models, on the Claude API, Amazon Bedrock, Claude Platform on AWS and Claude Models on Google Cloud (Anthropic managed). Amazon Bedrock (bedrock-runtime), Claude Models on Google Cloud (Google managed) and Microsoft Foundry list the Messages API alone, again for all models.

**Where can a call be forced?** The Messages API parameter `tool_choice` has two types that rule out a reply without a tool call. `{"type": "any"}` leaves the pick to Claude, while `{"type": "tool", "name": "send_email"}` fixes it and excludes the other tools. Eight models answer either type with a 400 error regardless of thinking settings: Claude Fable 5.2 and 5.1, Claude Mythos 5.2 and 5.1, Claude Opus 5.6 and 5.5, and Claude Sonnet 5.6 and 5.5. The remaining models accept forcing, except with manual extended thinking (`thinking: {type: "enabled"}`), where it returns an error.

**What works across models?** `{"type": "auto"}` does. Claude Opus 5.6 can therefore use a `send_email` tool under `auto`, thinking or explaining first, and it may also reply without calling anything.